**`io.modelcontextprotocol/clientInfo`**

`io.modelcontextprotocol/clientInfo` is a required `_meta` field on every request in SEP-2575, the Model Context Protocol (MCP) proposal created 2025-06-18. It identifies the client software and follows the `Implementation` schema. That schema demands `name` and `version`; any other fields are optional. A minimal value looks like this:

```json
{
  "io.modelcontextprotocol/clientInfo": {
    "name": "example-client",
    "version": "1.0.0"
  }
}
```

SEP-2575 documents the design as accepted, while the current MCP specification is authoritative.